**Understanding `the certificate is signed by an authority this host does not trust`**

`the certificate is signed by an authority this host does not trust` concerns the signer of the mail server's certificate. A self-hosted Claude Managed Agents server writes it to the log, and the `check-mail` command displays it, when that signer isn't a certificate authority the server trusts. You can replace the certificate with one from a trusted authority. Alternatively, you can set the server up to trust your own certificate authority. Either change is followed by a server restart.